"Plan, then build" is a step of Anthropic's workshop "Claude Code, Level 1: From Ticket to Pull Request". Attendees first use plan mode, in which they and Claude Code agree on the change before anything is built. After that agreement, they let Claude Code build the change and run the tests. The step puts into practice the habit Anthropic calls "plan before you build".